**Q: Inherited a Claude Haiku 4.5 agent that seems to know its remaining tokens, but nothing in our repo tells it. Where does that come from, and does it carry over to Claude Sonnet 4.6?**

The Claude API supplies it. The behavior is context awareness, meaning the model tracks how much context window it has left. For Claude Haiku 4.5 and Claude Sonnet 4.5, the API injects tags on its own, such as this update after a tool call:

```xml
<system_warning>Token usage: 35000/200000; 165000 remaining</system_warning>
```

Your repo has no trace of it because there is nothing to enable, and developers never send these tags themselves. It will not carry over: only those two models receive the tags, so Claude Sonnet 4.6 gets none.